# Retrospective: a clean deploy that Anthropic still couldn't reach

**What the team was building.** Customer-owned storage, a feature of Enterprise Frontier Safeguards (EFS, in beta), keeps a workspace's Sealed Safety Data in a bucket in the customer's own cloud account. This example team chose Amazon S3.

**What happened.** An engineer created the account through **Sign up for AWS (new)** and deployed the CloudFormation setup file. That one file produced the bucket, the KMS key and the IAM roles, as the Terraform version also does. A team using its own tooling would have built each of those separately. The engineer then clicked **Test setup** in the Claude Console, and it failed at the IAM roles.

**The false lead.** The team spent its time rereading the roles' trust policies, which were correct. Anthropic assumes the roles from AWS account `804820989669`, and a resource control policy (RCP) that denies AWS STS actions to principals outside the organization makes AWS refuse those requests whatever the trust policies say.

**The cause.** Accounts opened with **Sign up for AWS (new)** sit in an organization whose policies AWS manages. The `DenyAnyoneOutsideMyOrgAndAWS` statement in `ManagedAccountResourceControlPolicy` is an RCP of that kind.

**What to do differently.**

- Follow the order: update the AWS organization's policies first, then create the bucket and its key. The policy step is needed only when such an RCP exists.
- Read "Managed policies for your organization" in AWS's documentation before trying to change the managed policy.
- Plan for an exception that covers Anthropic's whole account. A narrower one should be enough, but Anthropic has seen **Test setup** pass only with the account-wide form.
- Run **Test setup** again after the change. Several failed checks mean that a policy is still blocking Anthropic.